**Q: I have a plugin's ID from our Claude Enterprise org. Is there an API call that gives me just that one plugin's details?**

Yes. The Claude API's Plugins API has a Get Plugin endpoint for this: `GET /v1/organizations/plugins/{plugin_id}`. Put the ID in the path, and the response is a single Plugin object describing that plugin. The `plugin_id` path parameter is a string, and plugin IDs carry the prefix `plugin_`, as in `plugin_01JyHfbRkZvD1gW7oTqXc3Ne`.

```
GET /v1/organizations/plugins/plugin_01JyHfbRkZvD1gW7oTqXc3Ne
```

The Plugins API is offered only to Claude Enterprise organizations. Claude Platform (Claude Console) organizations can't use it, and neither can organizations that have HIPAA readiness enabled.